**What does `{{OfTool: &addTool}}` mean in Go code for Claude? The double braces and the ampersand confuse me.**

It wraps a tool definition in the type that the request expects. In the Claude Go SDK, the `Tools` field of `anthropic.MessageNewParams` holds `anthropic.ToolUnionParam` values, not bare `ToolParam` values. The full line is:

```go
tools := []anthropic.ToolUnionParam{{OfTool: &addTool}}
```

The outer braces are the slice literal, and the inner braces are one `ToolUnionParam` element. `OfTool` is the union's field for a custom `anthropic.ToolParam`, and it takes a pointer, which is why `addTool` has the `&`. A second custom tool becomes another element, such as `{OfTool: &otherTool}`. Pass the slice as `Tools: tools` when calling `client.Messages.New`.